**Fixing an executor that under-calls the advisor**

Your coding agent pairs a Haiku executor, the model doing the work, with a stronger advisor model through the Claude API's beta advisor tool. The first assistant turn comes back and contains no advisor call. The remedy is to tell the executor so, briefly, in one more user message sent before it produces its second assistant turn. This technique is called the mid-conversation nudge. It is meant for under-calling executors and is recommended for Haiku; Sonnet executors need careful timing, and Opus executors should not receive it.